# Decision guide: declare, defer or define a tool in the Claude Messages API

Mid-conversation tool changes (beta) alter Claude's available tools through `tool_addition` and `tool_removal` blocks in a `role: "system"` message, which keeps the cached prefix intact. They run on models that support mid-conversation system messages, `claude-sonnet-5-6` and `claude-opus-5-6` among them. Defining by value, meaning that the block carries a full `tool_definition`, requires the `inline-tools-2026-09-15` header, available on the Claude API, Claude Platform on AWS, Claude Models on Google Cloud (Anthropic managed) and Microsoft Foundry.

**You know the tool at the first request and want it available at once.** Put it in `tools`.

**You know the tool at the first request but want to hold it back.** It still belongs in `tools`. Set `defer_loading: true`, and later offer it with a `tool_addition` block whose `tool` is `{"type": "tool_reference", "name": "..."}`.

**The tool only becomes known later.** This is what inline definitions are for. Append a system message whose `tool_addition` carries the whole definition.

**The schema has changed, or a server tool has a newer version.** Send the revised `tool_definition` under the existing name. It supersedes the old definition from that position in the conversation onward.

**The tool is computer use or browser use.** While the beta lasts, these two cannot be defined in a message, and trying returns a 400 error that explains the restriction. Declare them in `tools` and add them by reference.

**The tool is no longer wanted.** Withdraw it with `tool_removal`. That block takes a reference, never a definition:

```json
{
  "role": "system",
  "content": [
    {
      "type": "tool_removal",
      "tool": { "type": "tool_reference", "name": "get_weather" }
    }
  ]
}
```

Removal is reversible, because a later message can define the tool again or re-offer it.